A security-scanning product estimates each request's input tokens from the messages it sends. For scans that return an 800-line findings list several minutes after they start, the estimate always comes in low.

The scanner uses async tools on the Claude Messages API: it answers the call at once with a `tool_result` whose `status` is `"running"`, then sends a second `tool_result` for the same call, a late result, when the scan ends. The API adds short text of its own to both running results and late results, and that text counts toward input tokens.

In a late result, the addition grows with the output, at one or two tokens per line. An 800-line list therefore carries roughly 800 to 1,600 tokens for its lines alone. The estimator should allow for this. For tools that return in seconds, an ordinary result is simpler.